A researcher's lab affiliation has ended, and the lab removed her from its Claude organization. When she next opens Claude Desktop on her laptop, it can't load the lab's setup, and she wants the ordinary app back.

The lab manages Claude Desktop 3P through the Enterprise Admin Console, where Anthropic hosts its settings. After a user is removed from the organization, the app can't download the configuration at its next launch. She returns to standard Claude Desktop by choosing **Return to Claude.ai sign-in**, or by choosing **Restart** if a **Restart required** prompt appears.

One restriction may remain. If her device blocks other accounts, it keeps that block after her removal, until the block ends or someone removes it.